An owner or admin can make someone a manager of a Slack channel by direct assignment, with no role involved; `ccr_channel_manager_added` is the related event. If that assignment is what authorized the person to create a Claude Code agent proxy credential, the Compliance API's `ccr_agent_proxy_credential_created` activity shows `via_full_manage` and `via_entitlement_leg` as false and `granting_role_ids` as empty. The flag that names the case is `via_account_assignment`, set to true in `authorization_basis`. Older events that predate direct channel-manager assignments omit the flag, and a reader should take the missing value as false.